**Q: Build machine has `ANTHROPIC_API_KEY` baked in. If I add `--profile staging` to an `ant` command, which one gets used?**

The profile, provided you run the latest version of `ant`. The global `--profile` flag picks the named profile for that one command, and in the latest release of the Claude API's CLI it takes precedence over both `ANTHROPIC_API_KEY` and `ANTHROPIC_AUTH_TOKEN`.

```bash
ant models list --profile staging
```

With that version installed, you can leave the machine's variables in place and the command still runs under `staging`. The precedence is tied to the latest version, so check what the build machine has installed, and update `ant` there before depending on this behavior.